An outdated list of legal dates can do more harm than having no list, since it appears current while its contents are wrong. For that reason, one reference file in Anthropic's `ai-governance-legal` plugin asks for an update whenever one of its listed dates has gone by or one of its listed rules has changed, and requires the last-verified date at its head to be refreshed together with any edited entry. The file, current as of May 2026, is the AI Governance Currency Watch in the anthropics/claude-for-legal repository.